**What Claude Code needs to see checks without `/ship`'s commit and push**

Four things let Claude read checks and new comments in a session where `/ship` doesn't commit or push for you: a token made on your host and saved in git, a session running in a terminal, a remote that uses HTTPS, and an already open pull request at the start. The hosts covered are gitlab.com, bitbucket.org, and dev.azure.com. Two conditions each rule it out, namely an applied HIPAA configuration and a set `CLAUDE_CODE_DISABLE_NONESSENTIAL_TRAFFIC` variable. This reading adds to the conflict resolution and pushed fixes of what Claude Code calls a limited watch.